Claude Whiteboards, Anthropic's shared board where a team brainstorms with Claude, came with a dated default for Enterprise plans. The general availability announcement in the Claude changelog said the feature would turn on by default on January 6. That change was stated for eligible organizations that had not chosen a setting.